**Q: After integrating with scvi-tools, the biological differences I care about have disappeared along with the batch effect. Is there a name for this, and a fix?**

It is called over-correction: the model removes too much variation and biological signal is lost. Three remedies appear in the troubleshooting guide of the scvi-tools skill, part of Anthropic's Bio-Research plugin in anthropics/knowledge-work-plugins. One is switching to scANVI, which takes cell type labels and is built from an existing scVI model. Another is reducing model capacity to 10 latent dimensions. The last is registering batch as a categorical covariate, through `categorical_covariate_keys`, instead of using `batch_key`.

```python
scvi.model.SCANVI.from_scvi_model(scvi_model, labels_key="cell_type")

model = scvi.model.SCVI(adata, n_latent=10)
```